Building a model string by analogy, say by editing the version digits in a name that already works, risks a failed request, since the Claude API returns an error for any incorrect model ID. The safe habit has two parts: copy the identifier exactly, and prefer the alias for every model that has one. A developer who is unsure what the latest models are called can ask the Claude Models API, whose records carry each model's `id`.